**Four mistaken assumptions about signing in and out of the `ant` CLI**

`ant` is the Claude Platform CLI. It stores each sign-in under a named profile, and commands that name none use the active profile.

**"`ant auth login` will do for our build pipeline, thanks to `--no-browser`."**
That flag solves a narrower problem. The command normally opens a browser-based OAuth flow against the Claude Console, and `--no-browser` prints the authorize URL so that a person can paste the returned code into the terminal. The sign-in is still interactive and is intended for local development and scripting. CI, servers and containers should use Workload Identity Federation.

**"Signing in again lets me pick a different workspace."**
A profile holds on to its organization and workspace, and later sign-ins reuse both. Two routes lead elsewhere: a sign-in under a new profile, or a change to the existing profile's organization or workspace followed by a new sign-in.

```bash
ant auth login --profile staging
```

**"Logging out resets the profile."**
`ant auth logout` drops the active profile's stored credentials and leaves its organization and workspace in place. Wiping those settings takes `ant auth logout --all`, which applies to every profile, not only the active one.

**"Once I've switched back to `default`, the admin credential is gone."**
After a sign-in with `ant auth login --profile admin --admin`, activating another profile leaves the `admin` credential on disk. That suits someone who wants it for the next admin session. Anyone who doesn't can name the profile in a logout:

```bash
ant auth logout --profile admin
```

This revokes the profile's tokens on the server and deletes the credential.